**Postmortem: Three Rounds Spent Adding Text That Was Already There**

*This scenario is illustrative.*

**Background.** A team ran `/claude-api hillclimb`, the Claude API workflow for improving an app against a fixed eval, on a Claude-powered coding helper. The artifact under tuning was one large reference file covering several programming languages.

**What happened.** Early rounds went well. Transcripts showed the model under test hunting for facts or guessing at them because it had never been given them. Those were artifact gaps, the kind of failure that the analyze, apply, run loop is built to close, and continuing to add content was correct. Later rounds added more material and the test score stayed within noise.

**Why the gains ended.** The loop presumes that the artifact causes every failure. After the easy gaps were filled, the remainder was more likely to come from the grader, the harness, the artifact's structure or variance, none of which responds to another content round.

**Evidence for a structural cause.** Categorizing the failures turned up all three structural signs, any one of which is enough to place a failure in that bucket:

1. The needed content existed in the file, but the model had not reached it.
2. One review finding had recurred across rounds.
3. One language underperformed whichever feature the round targeted. A lagging provider would count the same way.

**Corrective action.** Structural failures call for reorganizing, not for more of the unreached content. The team gathered facts that were duplicated in several places into a single table, split the monolith file, and fixed the routing.

**What stayed in the normal loop.** A few transcripts still showed facts that the model never had. Those remained artifact gaps, and content iteration continued for them.